Claude Opus 5.5 at `medium`, its default effort, was tested under three output caps (per-turn token limits) on Anthropic's internal repository tasks. It solved 57.6% with a 16,384-token cap, 75.6% at 64,000 and 68.9% at 128,000. The last two figures are single runs. Neither of those larger caps cut off any Opus 5.5 attempt, so the cap does not account for the difference between them.